**Practice set: is this value acceptable to a self-hosted Claude Managed Agents server?**

A self-hosted Claude Managed Agents server takes settings from a YAML file and, for most settings, from environment variables. Decide on each case before reading the answer.

**1. `server.max_connections` is set to `1_000`.**
This does not fit the integer format, which allows plain digits only: no underscore, sign, or leading zero. Write `1000`.

**2. `health.check_interval` is set to `30`.**
A duration needs a unit, as in `30s`, `5m`, or `1h`. Write `30s`.

**3. A list setting is moved from the file to its variable.**
The YAML list becomes one comma-separated string.

**4. A text setting in the file holds `0123` with no quotes.**
Quote it as `"0123"`. The rule covers any text that looks like a number or a boolean. Without quotes the server might fail to start, or Helm might change the value silently.

**5. A setting labeled `bedrock` only remains after the team switches to another provider.**
The server won't start. Labels for a particular store or secret manager behave the same way.

**6. An "Environment only" setting is added to the file.**
Startup fails. Such a setting cannot be in the file.

**7. An operator searches for the variable of a "File only" setting.**
None exists, so the file is the place to set it.

**8. The server rejects a setting that Anthropic's self-hosted documentation shows.**
Upgrade the server. For notes on the common keys, see `cma-server.example.yaml` at the top of the release archive.